**Getting both meaning and exact keywords from one RAG search**

A developer building retrieval-augmented generation (RAG) may want search that understands what a question means and also matches its exact keywords. Semantic search over vector embeddings supplies the first strength, and lexical search with BM25 supplies the second. Running the same question through both methods side by side and merging what comes back produces more accurate retrieval. Claude Academy's "Claude with Amazon Bedrock" course teaches this design as hybrid search, built as a multi-search RAG pipeline once each method works independently.